**Two create calls, lots of fields. For a code-review setup on Claude Managed Agents, which settings belong to the agent and which to the session?**

The agent holds `model`, `system` and `tools`. The session holds `environment_id`, `async_tools`, `title` and `resources`, and points at the agent by ID and version. In TypeScript:

```typescript
const agent = await client.beta.agents.create({
  name: "Code Reviewer",
  model: "claude-opus-5-6",
  system: "You are a senior code reviewer.",
  tools: [/* toolset and custom tools */],
});

const session = await client.beta.sessions.create({
  agent: { type: "agent", id: agent.id, version: agent.version },
  environment_id: environment.id,
  async_tools: { type: "enabled" },
  title: "Code review session",
  resources: [/* repository entry */],
});
```

Agents are persistent, so create one during setup and reuse its ID. A session can override `model`, `system` or `tools` for itself only, through the `agent_with_overrides` form of `agent`.